`networkPolicy.egress.mcpServers` is a top-level value in the Helm chart for MCP tunnels in Claude Enterprise. While the chart's egress policy is on, this list needs the MCP server that a route points to. A missing entry is one cause to check when the tunnel's proxy logs `upstream connection failed` or `DNS lookup failed`. Apply the change after you edit the value.